Read first, then clean up, then retry: that is the order after the setup step of a Helm-installed Claude Platform MCP tunnel (research preview) fails. The failed pre-install hook Job is kept so you can inspect it, and removing it falls to you because hook resources aren't managed by Helm. The Job's name is `mcp-tunnel-setup`:

```bash
kubectl logs job/mcp-tunnel-setup -n mcp-tunnel
helm uninstall mcp-tunnel -n mcp-tunnel
kubectl -n mcp-tunnel delete job mcp-tunnel-setup
```